**Design review: a repository-creation workflow for the MCP project**

Suppose a contributor proposes a workflow to the Infrastructure Working Group of the Model Context Protocol (MCP) project. The workflow creates a repository on request, uses an approval rule that the contributor made up, and does nothing after creation. A reviewer compares it with the success criteria in the group's charter.

**Self-service.** The proposal points the right way. The group counts it as success when maintainers and contributors can complete routine administrative tasks through self-service workflows. The same criterion says that the approvals are defined by project governance, so the invented rule has to be replaced. Changing approval requirements is outside the group's scope.

**Consistency.** A rule that exists in this workflow alone also conflicts with a second criterion, which asks that the same roles and approval rules apply consistently across supported systems.

**Ownership and records.** The proposal does not say who is responsible for what it creates. Any resource that the Infrastructure Working Group manages is expected to have a named owner, recorded configuration, and instructions for maintenance, recovery, and removal. The reviewer asks for all three.

**Life after setup.** Creation is only one part of what the group wants automated. Its criteria call for automation that supports access changes, ownership transfers, and cleanup as well as initial setup. If the contributor cannot automate ownership transfer yet, the criterion allows a manual step to remain, provided that the step is documented.